**How `VideoProcessor` is used**

`VideoProcessor`, the Zoom Video SDK for Web class for modifying video frames before transmission, is used in four steps according to the Zoom plugin's reference in anthropics/knowledge-work-plugins. The developer creates a video processor worker, extends the `VideoProcessor` class, implements `processFrame()` to modify each frame, and outputs to an `OffscreenCanvas`.

```javascript
// video-processor-worker.js
class MyVideoProcessor extends VideoProcessor {
  constructor(port, options) {
    super(port, options);
  }

  processFrame(input, output) {
    const ctx = output.getContext('2d');
    ctx.drawImage(input, 0, 0);
    return true;
  }
}
```